After restricting Claude's shell commands, a robotics student wants proof that the restrictions hold. Two commands that Claude Code's Bash sandbox blocks give her that check.

She starts Claude Code in a project where sandboxing is on, choosing a folder other than her home folder, because the first command writes to the home folder. She switches to the Manual permission mode and asks Claude to run these, approving each one if asked:

```bash
touch ~/sandbox-probe
curl --noproxy '*' https://example.com
```

If Claude asks to rerun either command unsandboxed, she chooses **No**. Manual mode matters here: other permission modes can approve Claude's request to rerun a command outside the sandbox, and that rerun can then succeed. With a working sandbox, both commands fail, and she can ask Claude what each error says.